# Code review: request parameters ported from OpenAI to Claude Opus 5.6

This Python call uses the OpenAI SDK against Anthropic's OpenAI SDK compatibility layer. The `client` is an `OpenAI` client whose `base_url` is `https://api.anthropic.com/v1/`.

```python
response = client.chat.completions.create(
    model="claude-opus-5-6",
    messages=[{"role": "user", "content": "Suggest a title for a baking blog."}],
    max_completion_tokens=500,
    temperature=0.7,
    top_p=0.9,
    n=3,
    seed=42,
    frequency_penalty=0.5,
)
```

**Keep:** The `model` value is a Claude model name, as the layer expects. `max_completion_tokens` is fully supported, as are `max_tokens`, `stream`, `stream_options` and `parallel_tool_calls`. If you add `stop` later, every non-whitespace sequence works.

**Blocking, `n=3`:** The only valid `n` is 1, and anything else returns a 400 error.

**Blocking, `temperature=0.7`:** The layer takes 0 through 1 and caps larger numbers at 1. Claude 4.7 and later models, including Claude Opus 5.6, and Claude Mythos Preview answer any value under 1 with a 400 error. Delete the line.

**Blocking, `top_p=0.9`:** This field is forwarded to the model, and Claude 4.7 and later models and Claude Mythos Preview return a 400 error unless it equals the default of `0.99`. Supplying it alongside `temperature` is a separate cause of a 400 error. Delete it as well.

**No effect:** `seed` and `frequency_penalty` are ignored. So are `presence_penalty`, `logit_bias`, `logprobs`, `top_logprobs`, `metadata`, `prediction`, `service_tier`, `audio`, `store`, `user`, `modalities` and `reasoning_effort`.

**If you add JSON output:** Set `response_format` to `json_schema` with `strict: true`, and respect the structured outputs JSON Schema limitations. `json_object`, `text` and all other values return a 400 error. Describe the schema in a `description` inside `schema`, since `response_format.json_schema.description` is ignored.